**Q: I've always set `coordinator` to get several agents working together in Claude Managed Agents. That's still the way to do it, right?**

It's accepted, but Anthropic recommends `multiagent_20261001` in its place. The optional `multiagent` parameter of the beta Create Agent endpoint (POST `/v1/agents`, header `anthropic-beta: managed-agents-2026-04-01`) configures multiagent orchestration and takes one of two types: `coordinator` or `multiagent_20261001`.

With `coordinator`, the session's primary thread spawns session threads that run agents from a roster called `agents`. The recommended type has three members, `advisor`, `subagents` and `workflows`, and each is switched on or off separately:

```json
"multiagent": {
  "type": "multiagent_20261001",
  "subagents": {"type": "enabled"}
}
```